`iss`, the JWT's issuer claim, has to equal the `issuer_url` registered with Anthropic byte for byte in Workload Identity Federation on Claude Platform. A stray trailing slash or a different scheme counts as a mismatch, and the token exchange returns `401 authentication_error`. This command prints the claim from a token held in `$JWT`, so you can compare it with the registered value:

```bash
jq -rR 'split(".")[1] | gsub("-";"+") | gsub("_";"/") | @base64d | fromjson | .iss' <<< "$JWT"
```